On Google Cloud (Anthropic managed), the beta Delete Session Resource endpoint for Managed Agents is served from `claude.googleapis.com`. The URL includes the project, the `global` location and the workspace before `/invoke/v1/sessions/...`, and the Bearer token comes from gcloud:

```bash
curl https://claude.googleapis.com/v1/projects/$ANTHROPIC_GOOGLE_CLOUD_PROJECT/locations/global/workspaces/$ANTHROPIC_GOOGLE_CLOUD_WORKSPACE_ID/invoke/v1/sessions/$SESSION_ID/resources/$RESOURCE_ID \
    -X DELETE \
    -H 'anthropic-version: 2026-10-21' \
    -H 'anthropic-beta: managed-agents-2026-04-01' \
    -H "Authorization: Bearer $(gcloud auth application-default print-access-token)"
```